**Ruby LSP and Solargraph for anthropic-sdk-ruby**

Ruby LSP and Solargraph are two of the editor support tools covered in the CONTRIBUTING.md of anthropics/anthropic-sdk-ruby, the repository of the Anthropic SDK for Ruby. That guide says Ruby LSP has "quite good support for go to definition, but not auto-completion." It describes Solargraph the opposite way, with "quite good support for auto-completion, but not go to definition." The two can be installed alongside each other.